The tooltip on the **Ineligible** badge explains why a Claude Platform on AWS workspace can't select the **Enterprise Frontier Safeguards** card, and it tells you what to do about it. The badge appears on the card on the Claude Console's Data retention page. A hidden card is a separate case: when the Claude Console doesn't show the card at all, the step to take is contacting your Anthropic account team. Enterprise Frontier Safeguards is in beta.